**Why a TRES Finance tax-lot export may not match the Assets UI**

Quantities in one TRES Finance export can differ from what the Assets UI displays, and the tres-report-advisor catalog (TRES Finance plugin for Claude Code) treats that difference as expected. The reason is that the export lists individual tax lots instead of the current wallet balance. Its 22 raw_data columns, all on one tab, cover Purchase Date, Purchase Price ($), Original and Remaining Quantity in tokens (T), Unrealized Gain ($), Impairment ($), Fair Value ($) and Cost Basis Method, among others. This member of Cost Basis Reports is Cost Basis Stack Per Wallet, API type `COST_BASIS_STACK_PER_ACCOUNT`.